Rahul maintains an internal dashboard for a sales team, and his manager wants a list of the calls made between two dates. He needs to know which Zoom address to request and how to pass the range. The Phone API Service Pattern example in the Zoom plugin, part of Anthropic's knowledge-work-plugins repository, handles this in a JavaScript function named `getCallHistory(accessToken, from, to)`. It turns the two range values into a query string with `URLSearchParams` and appends that string to the Zoom Phone call history endpoint:

```javascript
const qs = new URLSearchParams({ from, to }).toString();
const res = await fetch(`https://api.zoom.us/v2/phone/call_history?${qs}`, {
  headers: { Authorization: `Bearer ${accessToken}` },
});
```

The parameter names in the URL are therefore `from` and `to`, matching the function's arguments, and the request goes to `https://api.zoom.us/v2/phone/call_history`.